Zocks, the AI assistant for financial advisors, can serve as a base for a firm's own development. A firm can connect Zocks client intelligence to its internal tools and to its AI agents. It can also build its own workflows, and those workflows run on the same client data that the firm's advisors use every day.